**Sentry connector for Claude: full tool list?**

The Claude marketplace listing shows 20 tools, in this order: `whoami`, `find_organizations`, `find_teams`, `find_projects`, `find_issues`, `find_releases`, `find_tags`, `get_issue_details`, `get_event_attachment`, `update_issue`, `find_errors`, `find_transactions`, `create_team`, `create_project`, `update_project`, `create_dsn`, `find_dsns`, `analyze_issue_with_seer`, `search_docs` and `get_doc`. Nine of the names begin with `find_`, three with `get_`, three with `create_` and two with `update_`. The remaining three are `whoami`, `analyze_issue_with_seer` and `search_docs`.